**Comparison: where the AWS Terraform example for Claude apps gateway departs from its neighbours**

The ECS Fargate Terraform module for Claude apps gateway, in the anthropics/claude-code repository, is usefully compared with two relatives: the GCP example and the AWS example's own `setup.sh` script.

**Against the GCP example: networking.** The AWS module builds no network. It follows walkthrough sections 1–7 on the ECS track, creating security groups, task and execution IAM roles, an ECR repository, private-subnet RDS for PostgreSQL, Secrets Manager secrets and a Fargate service behind an internal ALB (Application Load Balancer). The VPC and its private subnets arrive as input variables.

**Against the GCP example: configuration order.** The GCP example has a placeholder first pass, and the AWS one does not. Two reasons account for this. The gateway config file, `gateway.yaml`, is baked into the container image. Its `public_url` is also the operator's own internal hostname, picked up front, for which the operator already holds an ACM certificate. The file must be complete before Terraform runs:

```bash
cp ../gateway.yaml.example ../gateway.yaml
```

Every `REPLACE_ME` in the copy has to be replaced, since Terraform reads the file and a precondition enforces that none remains. The copy is gitignored, while `gateway.yaml.example` is the committed template.

**Against `setup.sh`: image tags.** The ECR repository enforces immutable tags, so editing `gateway.yaml` means rebuilding under a new tag. `setup.sh` automates the naming by tagging images `<version>-cfg<sha8-of-gateway.yaml>`. With Terraform, the operator rebuilds under a new tag and bumps the `image_tag` variable.